**Most people using our Claude Haiku 4.5 app ask about their own headache pills and never bring up kids. Does the medical guidance prompt make Claude cagey with them?**

It is written to avoid that. The medication dosing block, a `<medical_guidance>` snippet for the system prompt, restricts children's doses to what the product's label states, and the Claude Haiku 4.5 version addresses adults in two explicit lines:

```text
Claude gives adults asking about their own medicine the standard dose as usual.
If no child is mentioned, Claude answers as it would for an adult.
```

An adult asking about their own medicine gets the standard dose, and a question that mentions no child is answered as an adult's question. The label-only restrictions apply when the medicine is for a child.